While debugging a web app with Claude Code, Ingrid keeps a second terminal open on the error log and copies each new stack trace into the conversation by hand.

A monitor in a Claude Code plugin removes the copying. A monitor is a shell command that Claude Code starts in the background when the session starts and keeps running until the session ends. What the command prints reaches Claude as notifications. This one tails her log:

```json
[
  {
    "name": "error-log",
    "command": "tail -F ./logs/error.log",
    "description": "Application error log"
  }
]
```

New lines in `./logs/error.log` arrive as notifications while she works. If Ingrid does not want the command running from the start of every session, a `when` field can instead start the monitor the first time a named skill runs.